"I changed the back end, so why does the reply still appear all at once?" asks a developer at an electric vehicle charging network. Drivers are meant to see the Claude support chatbot's troubleshooting steps appear bit by bit, but only the server code has been touched.

Streaming, which delivers a response progressively while it is generated, needs work in two places. The Claude side uses the Anthropic Streaming API to support streaming responses. The client side needs a front end that is set up to handle incoming chunks of text, the successive pieces of the answer. The charging network's chat window was written to receive one finished message, so that code has to change too: it accepts chunks and displays each one as it arrives.